# The content model of an Inference hooks transcript

Inference hooks, available only to Claude Enterprise organizations, send governed requests to an AI security server that the organization runs. The server reads a JSON body called a frame and returns an allow or deny verdict. The conversation inside a frame lives in the `messages` array.

Every entry in `messages` has two parts: a `role` and a `content` array. The role is `user` or `assistant`. Tool results are placed under `user`, as in the content model of the public Messages API. The `type` field on each block in `content` tells four kinds apart.

**`text`** holds its content in a field also named `text`.

**`tool_use`** records a call the model made. It has an `id` that the matching result references, a `tool_name`, and an `input` with the arguments the model passed. On a tool call frame, the frame sent before tool calls run, it also has `tool_info`, an object saying who runs or provides the tool. Elsewhere `tool_info` is left out, and it is never `null`.

**`tool_result`** carries the output as text in `content`. Parts are joined by newlines, and binary parts such as images become placeholder markers, so raw bytes are never sent. The block also has `is_error`, `tool_use_id` (the `id` of the matching call), and its own `tool_name`.

**`attachment`** describes a file through `file_name` (the original name or path), `media_type`, and `size_bytes` (the original file's size). Its `text` field holds text content when available, such as extracted document text, an audio transcript, or link metadata. A prompt frame, sent before inference starts, never holds raw attachment bytes.

Unknown values appear as `null`. The exceptions are `type`, a `text` block's `text`, and a `tool_result` block's `content` and `is_error`. An image, for instance, is an `attachment` whose `file_name` and `text` are both `null`.